**Seeing an updated channel rule in Claude's behavior**

Edited guidance for Claude in a Slack channel is picked up by sessions that begin after the edit is saved. If you have just rewritten the tone or conventions Claude should follow, start a new session in that channel to work under the revised text. This timing describes the **Channel instructions** field in Claude Tag, which you edit and save on the channel's Configure page on claude.ai.